Last year an engineering director won approval for AI tools with one slide showing large gains. This year the budget committee wants much tighter numbers, and he wonders whether he did something wrong.

A similar shift happened at Spotify. Niklas Gustavsson, its Chief Architect and VP of Engineering, told Anthropic's Boris Cherny in the Office Hours interview that the discussion of return on investment (ROI) for AI tooling was initially fairly easy, because the improvements were so large.

That changed, he said, as maturity grew and costs improved: expectations for the precision of ROI estimates were going up as well. He gave this as the reason Spotify was trying to improve its measurement. The approach he described was linking pull requests and deployments to planned work, then to A/B tests and rollouts, so that value could be attributed back.